**Q: I assumed Oak National Academy was a commercial edtech company. Who's behind it?**

That assumption is mistaken. Oak National Academy is a publicly funded, independent body, and its sponsor is the UK Department for Education. Its listing in the Claude marketplace, where Oak's connector is offered, describes it in those terms. Oak provides teaching resources aligned to England's national curriculum, and it says that every one of those resources is free to use and adapt for pupils. The connector is the route by which those resources come into conversations with Claude.